`docker compose ls -a` shows whether other projects from the same directory exist when you stop a Docker Compose install of a Claude Enterprise MCP tunnel. The basic command, run in the deployment directory, stops the tunnel client and then removes the containers:

```bash
docker compose stop tunnel-client && docker compose down
```

Each additional project from that directory gets the same command, with `-p <name>` added after both uses of `docker compose`.